Calendly in Claude covers meeting follow-up as well as scheduling, according to its Claude marketplace listing. The listing says users can find meeting recaps and summarize them, revisit key decisions and action items, and access transcripts. It adds that all of this is possible "without leaving Claude," so the recap work happens in the same place as the conversation.